**I just rolled out Claude Code to our engineering team. Are people limited to certain MCP servers out of the box, or do I need to set something up?**

They aren't limited. By default, anyone running Claude Code can connect any MCP (Model Context Protocol) server they choose, so any limit is one that you set up.

As an administrator, you can restrict which servers run in your organization. The options range from deploying a fixed approved set to disabling MCP entirely. You can also go the other way and provide servers to every user.

These restrictions cover the servers that Claude Code loads itself, which includes the claude.ai connectors it fetches. Connectors in cloud and desktop app sessions have their own controls, so check those too if your team works there.